**Q: Which Agent Skills did Anthropic make for finance work?**

Just after launching Agent Skills, Anthropic enhanced Claude for the financial services sector with these skills for finance professionals:

- DCF model builder constructs discounted cash flow models with proper WACC calculations and sensitivity analysis.
- Comparable company analysis generates comps tables with relevant multiples and benchmarking.
- Earnings analysis processes quarterly results and creates investment update reports.
- Initiation coverage builds comprehensive research reports with financial models.
- Due diligence structures M&A analysis with standardized frameworks.
- Pitch materials creates client presentations that follow industry standards.

Anthropic presents this as an example of deploying Claude to a new vertical by equipping a general agent with MCP servers and skills.